A chess training site is moving its backend from shell scripts to TypeScript. One script posts thousands of finished games to Claude for written commentary in the background, and the developer wants to know which SDK calls replace it.

That script talks to the Message Batches API, whose HTTP endpoint is `POST /v1/messages/batches`. Anthropic's TypeScript SDK puts the same API under `client.messages.batches`, next to the rest of the Messages API. The client is made like this:

```typescript
import Anthropic from "@anthropic-ai/sdk";

const client = new Anthropic();
```

Four methods cover the life of a batch, which is a group of Messages API requests processed asynchronously. `client.messages.batches.create` submits the games, `client.messages.batches.retrieve` reports progress, `client.messages.batches.results` delivers the commentary, and `client.messages.batches.cancel` cancels the batch. The last three take the `id` of the batch that `create` returned.